Daniel MacArthur of the Garvan Institute of Medical Research told Anthropic that it is easy for organizations to express excitement and support for AI. The big test, he said, is how fast an organization can go from having a postdoc excited about agentic coding tools to that postdoc using them to write real software. Passing it takes more than setting up an enterprise agreement. In his view organizations must work out how to support their teams, build the right guardrails and clear everything out of their way.